**Q: Preserved-thinking check on the Claude API: will moving a cache marker or changing `max_tokens` trip it?**

Neither will. On models that run it, the preserved-thinking check ties each thinking block to the conversation that produced it, and edits to `system`, `tools` or earlier messages invalidate the block. Four things sit outside the check:

- `cache_control` markers
- `effort`
- `max_tokens`
- `tool_choice`

Changing these does not fail the check. Passing the check and keeping the prompt cache are separate questions, however. A change to top-level `effort` between requests is outside the check, yet you should still treat it as starting the prompt cache over.